**Lifting Claude Desktop's account block across all devices**

To let personal and other organizations' accounts back into Claude Desktop on all devices, an administrator changes one setting in the Enterprise Admin Console. If people are also leaving the organization, sequence the work: wait until their devices have received the update before removing them, since the device of a removed user can't receive it. The setting is under **Organization settings > Desktop 3P > Connection**, in **Desktop sign-in**, where the administrator turns off the switch named **Block other accounts after a member signs in**.